**Reference: Content Rules in Adam Ward's Claude Code Sales Digest**

The weekly digest that Anthropic field marketer Adam Ward built with Claude Code sends each sales rep a Monday Slack message about marketing activity relevant to the rep's accounts. Its content rules grew out of a pilot with a 10-person sales team. One week in, the prompt held nine such rules, and every one came from feedback given by a seller or a manager. Ward summed up the process in his August 24, 2026 article: "User feedback is the real prompt engineering."

He described several of the rules:

| Situation | Rule |
|---|---|
| An event had no URL in its source sheet, and in an early run Claude wrote a plausible-looking link that led nowhere | Never invent a URL; a link renders only when the address matches the sheet character for character |
| Sellers could not register anyone for events without links | A later version removed linkless events from the briefing entirely, as noise |
| A seller flagged an engineering VP suggested for a workshop meant for knowledge workers | Contact titles are checked against the event's intended audience, and mismatches are dropped without comment |
| A retail account and a finance dinner | An industry gate keeps retail accounts off finance dinner invitations |
| A brand-new seller has no accounts yet | The seller gets a short welcome note instead of a blank message |

The rules were reused for a second audience. When Anthropic's business development representatives (BDRs) asked for their own digest, the team copied the prompt and altered a single field, because BDRs are tied to accounts through a different CRM relationship than account reps are. The content rules and prompt structure transferred unchanged, and the BDR version was live within two days.